Leila's warehouse load failed because three columns she had marked as required received empty values, even though she had asked for a breakdown on each. She pulls from the legacy Claude Enterprise endpoint `GET /v1/organizations/analytics/usage_report` with a `read:analytics` API key, where grouped rows can still carry nulls.

- `context_window` (`0-200k` or `200k-1M`) can be null when the usage has no context-window tier, such as code execution.
- `inference_geo` (`global` or `us`) can be null when the region is unset. These are the rows that the filter `inference_geos[]=not_available` matches.
- `model` can be null when usage or cost isn't attributed to a specific model, such as code execution or some flat fees.

Leila makes the three columns nullable and reloads. New integrations should use `GET /v1/organizations/analytics/usage` instead.